Routing by effort means sending some share of tasks to Claude Opus 5.5 at `low` and the remainder to `medium`. For its 134-task coding benchmark on Claude Managed Agents (October 2026), Anthropic computed this mix as a straight line between the two measured results and never ran it. Claude Opus 5.5 at `medium` with Claude Haiku 5.5 subagents, taken at its own cost, was indistinguishable from that line. It passed 1.1 percentage points more with no delegation prompt (interval 1.2 fewer to 3.3 more) and 0.5 more with the prompt (2.3 fewer to 3.2 more).